Screenshots from a computer use agent can stay with a thread rather than being re-uploaded every turn. Workflows heavy in documents and images can send smaller requests. Long-running coding agents, whose conversations grow with each tool result or file edit, are a third case. Anthropic lists all three as active sessions where latency matters, the kind of session it says is best served by message threads in the Messages API.